The `signature` on a `compaction` block has to travel with it untouched. After on-demand compaction (Claude API beta), the application takes the returned assistant message and puts it where the messages it sent used to be. The block stays exactly as the API produced it. From then on, each request carries one `compaction` block and no more, in first place, together with the `compact-2026-09-04` beta header. A request body looks like this:

```json
{
  "model": "claude-opus-5-6",
  "max_tokens": 2048,
  "messages": [
    {
      "role": "assistant",
      "content": [
        {
          "type": "compaction",
          "content": "Summary of the conversation: ...",
          "signature": "EuYBCkQY..."
        }
      ]
    },
    { "role": "user", "content": "Now do the same for Ingredient." }
  ]
}
```